`allowed_hosts`, the array inside `networking` on a Claude Managed Agents (beta) `environment_variable` vault credential, answers one question: for which destination hosts does the real secret replace the placeholder? It says nothing about position within the request. That second question belongs to `injection_location`, whose `header` and `body` booleans pick the request parts. Neither setting depends on the other, so listing a host does not enable a location, and enabling a location does not add a host.